`TUNNEL_TOKEN` carries the connect token into the gateway pods of a Helm-installed Claude Enterprise MCP tunnel, drawing its value from a Kubernetes Secret. To print the Secret that each pod reads, run:

```bash
kubectl -n mcp-tunnel get pods -l app.kubernetes.io/instance=mcp-tunnel,app.kubernetes.io/component=gateway \
  -o jsonpath='{..env[?(@.name=="TUNNEL_TOKEN")].valueFrom.secretKeyRef.name}'
```

When replacing a leaked token that you store yourself, move on to deleting the old Secret only if the output holds the new name and no other. Replace `mcp-tunnel` with your install name if you use a different one.